Staff at a garden center pass a few iPhones around to use a plant care assistant, and the manager wants to see how many questions each employee asks. The developer assumed the credential the phone receives for Claude would reveal who is holding it. It doesn't.

The app authenticates with App Attest in Claude for Foundation Models, a beta Swift package for the OS 27 betas:

```swift
ClaudeLanguageModel(name: .sonnet5, auth: .appAttest(clientID: "clid_..."))
```

App Attest establishes that a physical device is running a genuine, unmodified build of the registered app. The access token Anthropic issues afterward is scoped to a workspace and carries no end-user identity, so it says which app is calling and nothing about the person using it. Telling employees apart, and counting questions for each of them, is logic the developer has to build into the app.